**`put-project-data-retention-storage` gives ConflictException. Wrong bucket ARN?**

*I'm a platform onboarding an end customer to Enterprise Frontier Safeguards (EFS) on Amazon Bedrock. The project is linked to their user profile, but saving the bucket and key fails.*

That error is about timing. A `ConflictException` from `aws bedrock put-project-data-retention-storage` during EFS onboarding means AWS has not yet received Anthropic's approval. Wait a few minutes and run the command again. Once the approval has reached AWS, you can save the bucket and key on the end customer's Bedrock project and move on to enrolling that project in EFS.